**I created a pile of test sessions on my self-hosted Claude Managed Agents Compose stack but never messaged most of them. Idle ones cost nothing, surely? Because my new session's tool calls are stuck.**

Those unused sessions can be the cause. The Docker Compose stack starts 10 workers, and each worker runs one session's sandbox container at a time. A session claims a free worker when you create it, before any message arrives. If it never gets a message, it holds that worker for up to an hour. Once all 10 are taken, tool calls from any other session wait for a worker. To confirm, count the sandbox containers:

```bash
docker ps --filter label=cma-server.sandbox
```

Ten containers in the list means that every worker is occupied, and you should archive the sessions you don't use.